Anthropic's Pelanor case study describes enterprise cloud costs as a black box. In its account, companies spend millions on shared Kubernetes clusters, databases and AI workloads, yet they cannot work out which teams, products or customers actually drive those costs. It says traditional FinOps tools, the software used to manage cloud spending, only show billing summaries, so they cannot connect a $50,000 spike to the specific feature launch or customer surge that caused it.